**Interrupted calls and the next message**

An interrupted call is a tool call that a pause cut short, and on a self-hosted Claude Managed Agents server it isn't necessarily gone. Once the agent is unpaused and the session gets its next message, the call can run again in a sandbox with the same `/workspace`. Archiving the session blocks that rerun at a price. There is no way to undo it, and `/workspace` can be lost at the stack's next check, which may happen immediately.